**The renewal audit from Cowork tells me who's red. Fine. How do I get it to say what to do about them?**

Add one line to your renewal risk audit prompt in Claude Cowork:

```
for every red, suggest the next action and who runs it
```

The base prompt scores each account renewing in the next 90 days red, yellow, or green on product-usage trend, recent sentiment, and open exec commitments, and explains the signal behind each score. With the extra line, every red account also gets a suggested next step and a person to run it. The audit then serves as the save plan too.